**Q: I'm reviewing a one-line pull request that replaces our Claude model ID with the newer version's. Approve?**

Hold it for now. Changing only the model ID can cause errors, so the author should first work through the migration guide for the new model. Test the newer Claude model in this order before switching:

1. Find out whether it has data retention requirements. Some models do, Claude Fable 5.2 among them.
2. Follow its migration guide.
3. Audit your prompts against it.
4. Sweep the effort parameter, because the default level and the thinking done at each level can differ.
5. Compare its score and its cost per completed task with those of the model you run today.

Approve once those results are attached.